Renaming a service account is not possible through an update in the Claude API. An account called `ci-deploy-bot` keeps that `name`, because the field is immutable. What an administrator can alter is the account's `description` and its org-level role, `organization_role`. Those two are the only mutable fields of Update Service Account, the endpoint at `POST /v1/organizations/service_accounts/{service_account_id}`, and they can be changed only while the account is not archived.